**After going back one version of self-hosted Claude Managed Agents (it still has workload authorization grants), one `wag` credential is gone and another looks different. Is there a special repair procedure?**

Use the normal steps for giving an agent access. Set `agent_identity.wag` on that release, then replace both the missing and the changed credential. Grants are in beta, and adding a credential needs both betas:

```bash
ant beta:vaults:credentials create \
  --vault-id vlt_011CZkZDLs7fYzm3hXhGLUvx \
  --display-name Tickets \
  --beta managed-agents-2026-04-01,self-hosted-2026-12-01 \
  --auth '{type: wag, mcp_server_url: "https://mcp.example.com/tickets", scope: "tickets:read"}'
```

Pass `auth` in the `--auth` flag, because some `ant` releases drop `scope` from standard input with no error. Then check that the scope or tenant you sent isn't missing or `null` in the response.